# Case Study: Generating Long Technical Reports in Message Batches

An engineering consultancy produces hundreds of long reports with Claude. Each request includes the same large style manual, plus site photos that differ per report. The team checked its design against the Message Batches API, which processes Messages requests asynchronously in bulk.

**Model and platform.** The team picked Claude Opus 5.6 (`claude-opus-5-6`) on Claude Platform on AWS. Every active model supports batches, including Claude Sonnet 5.6 and Claude Haiku 5.5, and the feature is stable on AWS as well as on the Claude API and Claude Models on Google Cloud (Anthropic managed).

**Inputs and tools.** Photos were no obstacle, since vision can be batched, along with system messages and extended thinking. Code execution and web fetch were usable because all server tools are supported. One prototype relied on Async tools, which aren't available in batch requests, so that part was redesigned.

**Long output.** Resumable Messages, a beta feature for continuing a long response in a later request, can be included in a batch, as can most beta features. The team learned that "most" has an exception: its `server_timeout_minutes` setting, from the Server timeout beta, returned a validation error. A batch request uses the default server timeout, so the parameter was dropped.

**Shared context.** The style manual repeats across every request, which made prompt caching attractive. Because a batch can take longer than 5 minutes to process, the team chose the 1-hour cache duration, the option worth considering for better cache hit rates when batched requests share context.